**Where placement facts go in the Claude Cookbook ad-clearance example**

An ad image does not tell a reviewer where the ad will run, on which channel, or whether the advertiser is managed or self-serve. The Claude Cookbook content policy enforcement guide of August 13, 2026 keeps such facts apart from extracted fields, in a smaller schema called the context schema. For its fictional ad network, the Python notebook prints the four properties and their allowed types or values:

```json
{
  "country": "string",
  "state": ["string", "null"],
  "channel": ["display", "social", "video", "email"],
  "advertiser_tier": ["managed", "self_serve"]
}
```

These definitions are stored in `data/ad_creatives/context.json`.